Getting to the demo of Anthropic's openshell-policy quickstart, with the NVIDIA OpenShell gateway in Docker, takes five lines of preparation before the dispatcher starts. All but the third pass through `scripts/ops`, which executes them in the ops container beside the gateway.

```sh
scripts/ops make test
scripts/ops make keys && scripts/ops make check
make apply && make image
scripts/ops make openshell-settings
scripts/ops make enforce-check
scripts/ops make dispatcher
```

Three further commands follow in terminals of their own: the reviewer, the audit collector and finally the demo. `OPS_ANT_PROFILE=1` supplies the user's `ant auth login` profile to the first and last.

```sh
OPS_ANT_PROFILE=1 scripts/ops make reviewer
scripts/ops make audit
OPS_ANT_PROFILE=1 scripts/ops make demo
```